**I was told that `usage_report` in the Claude platform's organization Analytics API gives dollar amounts over time. Is that right?**

No, it reports tokens. In the beta organization Analytics API on the Claude platform, that path belongs to Get Token Usage Over Time:

```
GET /v1/organizations/analytics/usage_report
```

The response is token usage over time across a date range. For cost in USD over time, the endpoint is Get Cost Over Time, `GET /v1/organizations/analytics/cost_report`. Both of these carry the Legacy label in Anthropic's API reference, which describes `usage_report` as "[Legacy] Get token usage over time across a date range."